**Q: A colleague told me the claude-for-legal clinic plugin gives students a memo outline to work from, and that it also watches deadlines. Is that accurate?**

Yes, both are features of the legal-clinic plugin in Anthropic's claude-for-legal repository. `/legal-clinic:memo` builds an IRAC memo scaffold, meaning the structure of a case memo plus a list of research gaps for the student to fill. Its pedagogy setting defaults to "guide." `/legal-clinic:deadlines` tracks deadlines across the clinic's active docket. It can show, for example, what falls due in the next 14, 7, 3 or 1 days, and it issues warnings according to the cadence your clinic uses.